A school librarian in Ohio has been paying out of pocket for AI tools to help plan reading units, and she assumes any educator program is meant only for classroom teachers. Claude for Teachers covers her role. Eligibility extends to educators who work in US K-12 schools and districts, a group that includes librarians along with classroom teachers, instructional coaches, specialists, interventionists, counselors, and other certificated staff.

Verified educators pay nothing for Claude for Teachers through July 30, 2028. That free period applies in both cases: when she signs up alone as an individual educator, and when her school or district creates an organization for all of its staff. To get started on her own, she verifies with her school email address.